Andrei compares what Claude Code's app expects with what his company's self-hosted GitHub offers, and finds a gap: there is nothing about merge queues on his instance. He fears the rollout has to be postponed.

It can go ahead. When a GitHub Enterprise Server (GHES) instance doesn't offer the Merge queues permission or the `merge_group` event, the Claude Code GitHub App should be created with the manual setup instead of the guided one, and both items should be omitted. To reach it, an Owner opens the GitHub Enterprise section of **Organization settings > Git providers**, clicks **Connect** or **Add instance**, and selects **Add manually**.

Cloud sessions, Code Review, Claude Security and plugin marketplaces all work without those two items. GHES support is available for Team and Enterprise plans, while Claude Security is in public beta for Enterprise plans.